`installedUpdateEnforcementHours` in Claude Desktop on 3P (third-party deployments) times the restart for a newer version installed while the app was open, provided `disableAutoUpdates` and that restart are both on. Only time with the app open and the device awake counts, and the restart waits while Claude is mid-task on the device. With no number set, macOS also waits up to 72 hours while the keychain is locked. Where the system reports no idle time, as in some Wayland sessions, an unset key never restarts, so set a number there.